The claude-md-improver skill, in the CLAUDE.md Management plugin from anthropics/claude-plugins-official, turns each CLAUDE.md file's score out of 100 into a letter grade. An A (90-100) means comprehensive, current and actionable. A B (70-89) means good coverage with minor gaps. A C (50-69) means basic info with key sections missing. A D (30-49) means sparse or outdated, and an F (0-29) means missing or severely outdated.